A technical writer's Claude Code plugin keeps its main skills in `skills/`. A colleague contributed several more in a folder called `extra-skills/`, and she has been copying them across by hand after every change.

The `skills` field in the manifest, `.claude-plugin/plugin.json`, removes that chore. It takes a path or an array of paths to directories to scan. Each one is either a directory of `<name>/SKILL.md` folders or a single folder holding `SKILL.md` directly.

```json
{
  "name": "docs-kit",
  "skills": ["./extra-skills/"]
}
```

This field adds to the default `skills/` scan instead of replacing it, so her existing skills keep loading without being listed. For a plugin whose `SKILL.md` sits at the top level, the value `"."` names the plugin root.